A small game studio has an engine in C++, editor tools in C# and a companion app in Swift. Its lead programmer, Ingrid, is tired of Claude locating functions by searching for text that appears in hundreds of files.

Code intelligence plugins let Claude Code find definitions and references by symbol and see diagnostics after edits, in terminal sessions. Each one relies on a language server binary installed on the machine. For C/C++, the plugin is `clangd-lsp` and the binary is `clangd`. For C#, `csharp-lsp` uses `csharp-ls`, a .NET tool. For Swift, `swift-lsp` uses `sourcekit-lsp`, which is included with the Swift toolchain.

Ingrid installs each binary using the command in that plugin's README, runs `claude`, and adds the plugins one at a time, starting with the engine:

```
/plugin install clangd-lsp@claude-plugins-official
```